An oceanographer has been pasting a long conversation about tide models into a text editor, message by message, to keep a record of the reasoning. While he still has access to the standalone Claude Science app, an export does this in one pass.

He opens the chat's menu, chooses **Export session**, then selects **Download**. The result is a JSON file of that single chat, so he repeats the steps for each chat he wants to keep. The JSON file doesn't include files, which means the charts and datasets have to be downloaded separately.

Exporting isn't required for moving the chat to Claude. It also works only with app access, which doesn't extend past December 16, 2026 (January 8, 2027 for Enterprise).